Optimizing how frames are generated, or lowering the resolution, is the fix that the partner-built Zoom plugin's Windows Send Raw Video example (anthropics/knowledge-work-plugins) recommends when an application cannot produce custom frames as fast as the frame rate calls for. In the example's account, that slow generation explains why video injected through a virtual camera falls short of its rate. The troubleshooting entry carries the title "Frame Rate Too Low".